**Q: Our team pulls Claude Code session transcripts through the Compliance API. My notes say those session endpoints are still beta. Is that current?**

Your notes are out of date. As of August 26, 2026, the Compliance API session endpoints are out of beta for two kinds of sessions: Cowork sessions and Claude Code sessions. These are the endpoints used to retrieve session transcripts.

Be careful about scope when you update your notes, because the change names those two products only. On the same date, the local session endpoints (the ones covering sessions on users' machines) began returning Claude Science and Claude for Microsoft 365 transcripts, and that newer coverage was introduced in beta for Claude Enterprise organizations.